The organization's rate limit stays in force when a workspace on the Claude API is given its own input-token limit. The workspace limit is an additional constraint next to the organization's, never a replacement for it. This holds for both input-token limiter types named here, `input_tokens_per_minute` and `input_tokens_per_minute_cache_aware`, when they are set through Set Workspace Rate Limits in the beta organization API.